Maine's LD 2082 and Tennessee's SB 837 are two entries in the state-law table of the AI Governance Currency Watch, a reference file in Anthropic's AI Governance plugin (anthropics/claude-for-legal) with status as of May 2026. The file says LD 2082 was signed on April 13, 2026 and prohibits AI-delivered therapy without a licensed professional. For SB 837, it says that "person" in the Tennessee Code does not include AI. Each state's legislature is named as the place to verify.